**Lab exercise: a word-counting tool in Python, first synchronous, then async**

In this exercise you give Claude one small tool through the Anthropic Python SDK's tool runner, the beta helper that executes tools and manages the back-and-forth with the model.

*Part 1: define and run.* Write an ordinary function with type hints and a docstring, then put `@beta_tool` above it. You write no JSON schema, because the decorator builds one by inspecting the arguments and the docstring.

```python
from anthropic import Anthropic, beta_tool

client = Anthropic()


@beta_tool
def count_words(text: str) -> str:
    """Count the words in a passage.

    Args:
        text: The passage to count
    """
    return str(len(text.split()))


runner = client.beta.messages.tool_runner(
    model="claude-opus-5-6",
    max_tokens=1024,
    tools=[count_words],
    messages=[{"role": "user", "content": "How many words are in 'the quick brown fox'?"}],
)
for message in runner:
    print(message)
```

Three details deserve attention. The decorated function itself goes into `tools`. The `for` loop over `runner` hands you each message. The count is wrapped in `str(...)` because a number has to be encoded as a string before it is returned, and that string becomes one text content block.

*Part 2: adapt the tool for the async client.* The tool definition changes in two places. The decorator becomes `@beta_async_tool`, and the function is declared with `async def`:

```python
@beta_async_tool
async def count_words(text: str) -> str:
    """Count the words in a passage.

    Args:
        text: The passage to count
    """
    return str(len(text.split()))
```

*Check yourself.* To return both a word count and a character count, build a dictionary and pass it through `json.dumps(...)`, since a JSON object also needs encoding as a string.